`compose.config.yaml` is the wrong file to edit once a self-hosted Claude Managed Agents Compose stack is running with the mock sign-in provider from `docker-compose.oidc.yml`. In that setup, server settings are changed in `compose.config.oidc.yaml`. After saving your edits, restart the server container:

```bash
docker compose restart cma-server
```

The mock provider is for throwaway data only, because anyone who reaches it receives an administrator's token.